`/wrap-up` is what Anthropic's launch-your-agent skill for Claude Code invokes at the end of a Claude Managed Agents build, and it owns the close. It reopens the agent's overview page and provides a recap table of the primitives the founder now has, the run log, 1–2 extensions tailored to the founder, and a hygiene sweep.